**My Zoom web meeting app runs on Apache. What do I put in the config so SharedArrayBuffer works?**

SharedArrayBuffer, the shared-memory web API that the Zoom Meeting SDK Web uses for features such as 720p video sending and virtual backgrounds, requires cross-origin isolation. The SharedArrayBuffer guide in the partner-built Zoom plugin, in the anthropics/knowledge-work-plugins repository, enables it on Apache through `.htaccess`. Two `Header set` directives go inside an `<IfModule mod_headers.c>` block:

```apache
<IfModule mod_headers.c>
    Header set Cross-Origin-Opener-Policy "same-origin"
    Header set Cross-Origin-Embedder-Policy "require-corp"
</IfModule>
```

The first sets the opener policy (COOP) to `same-origin`, and the second sets the embedder policy (COEP) to `require-corp`. Be aware that `require-corp` blocks third-party resources that lack CORS headers.